An insurance claims workflow runs on Claude Opus 5.6. The agent fetches policy details and repair estimates through tools, and a human adjuster then records a decision. The application appends that decision directly after the tool results as bare text: "Approved up to the estimate." In testing, Claude sometimes carries on as though no decision had been made.

This is a known behavior of Claude Opus 5.6. A decision or handoff note that follows tool results might be ignored unless it starts with a line that introduces it. The remedy is to open the note with a sentence saying what it is:

```text
The adjuster has reviewed the claim. Their decision follows.
Approved up to the estimate.
```

The same treatment suits a handoff note, such as one passing the claim to a different team after a round of tool calls.